`budget_create_only` is the reason that the beta Update Session endpoint (`POST /v1/sessions/{session_id}`) of the Claude API gives when it rejects an attempt to add a budget, the enforced spend ceiling, to a Managed Agents session created without one. A related limit applies to removal: after a request has sent `budget: null`, that session's budget cannot be re-added.